A school's technology coordinator keeps a spreadsheet of the add-ons that staff use with Claude, and one column records the actions each add-on exposes. A teacher has asked her to add an entry for a classroom-materials plugin, and she needs the exact names. The plugin is Diffit, and its Claude marketplace listing has a "Tools" heading that names two tools:

```
create_resource
get_resource_status
```

She copies both identifiers exactly, in lowercase with underscores. The listing also gives her context for a notes column: it says a user asks Claude for what they need, Diffit generates the resource while the user watches, and the user can then open it in Diffit to edit, add activities, print or export. Her finished row reads Diffit, two listed tools, `create_resource` and `get_resource_status`.